Requests checked by Inference hooks contain the entire conversation along with the newest message. Inference hooks are the Claude Enterprise feature that asks an organization's AI security server, an HTTPS service run by the organization or its security vendor, to allow or deny a request before inference. A message the server denied is therefore part of each later request. If the server evaluates the whole transcript, it denies those later requests as well. To continue, the user removes the denied content from what the app sends next, and that includes any file Claude would read again.